**Blast radius of a vault key**

Blast radius, for an API key stored in a Claude Managed Agents (beta) vault, is the extent of what can be affected if the agent behaves unexpectedly. It grows with the key's permissions, because the agent can do anything the key allows. A key broader than the task requires widens that radius. The recommendation is to scope each key minimally, granting only the permissions the task needs.